Before approving a change, a print shop's lead developer wants to know which port, log level and certificate paths the gateway in front of the job-queue MCP server will use once Claude Enterprise connects. In the reference MCP tunnel deployment on Docker Compose, that gateway is the proxy (`mcp-proxy`), and `config/mcp-proxy.yaml` begins with these values:

```yaml
listen_addr: ":8080"
log_level: info
shutdown_timeout: 30s
local_tunnel_client: true
tls:
  cert_file: /data/tls.crt
  key_file: /data/tls.key
```

The proxy listens on port 8080, logs at `info`, and reads its server certificate and key from `/data`. With `local_tunnel_client: true`, it refuses unknown keys in this file. The Compose file gives `mcp-proxy` a `stop_grace_period` of `35s`, longer than the `30s` shutdown timeout. Your own `routes` and `upstream.allowed_ips` complete the file. The proxy doesn't authenticate its caller, so keep `ports` entries out of the Compose file.